**Curious about the order of operations. In Claude's orchestration mode example, does the model divide the work blind, and am I the one who has to merge what the subagents send back?**

No on both counts. Orchestration mode is a session-level switch for maximum thoroughness, and the Python example runs it on `claude-opus-5-6` at `xhigh` effort. With the mode on, expect three stages for a substantive task. The model first scouts with a few bash commands. It then dispatches the Workflow tool, which runs subtasks as parallel subagents, without being prompted. Finally, it synthesizes the subagent reports into one final answer. Trivial or conversational requests skip the fan-out. The bash commands execute directly on your machine with no sandbox, including the early scouting ones.